**Decision guide: how should a Claude Code plugin deliver its MCP server?**

An MCP server gives Claude tools from an external system. A plugin author's choice of delivery depends on where users work and on whether the server is already packaged.

*Users work in Claude Code or in local Cowork sessions.* A local stdio server, one started through `command` such as `node` with `${CLAUDE_PLUGIN_ROOT}/server.js` as its argument, is enough. It runs in Claude Code and in a Cowork session that runs on the user's machine in the Claude Desktop app.

*Some users work on claude.ai.* A local stdio server doesn't run there. Reference a remote server by its `https://` URL, which claude.ai and Cowork offer to the user as a connector.

*The server is a packaged bundle.* The `mcpServers` key in `.claude-plugin/plugin.json` accepts an MCPB file, with the extension `.mcpb` or the older `.dxt`, as a path inside the plugin or an `https://` URL. The `name` in the bundle's manifest becomes the server's name.

*The bundle needs input from the user.* Its manifest can list settings in a `user_config` block. Until every required setting has a saved value, the server doesn't start, and the **Errors** tab of `/plugin` reports `Bundled MCP server "<name>" was not started: it needs configuration`.

Where the bundle lives affects how users fill in those settings. For a plugin from a marketplace, they select it on the **Installed** tab of `/plugin` and choose **Configure**. Passing `--config <server>.<key>=<value>` to `claude plugin install` also works, but only on Claude Code v2.1.285 or later and only for a bundle packaged inside the plugin.